**Third-party fonts in an MCP App**

A developer who wants a third-party typeface in an MCP App, the widget that Claude shows in a sandboxed iframe, should prefer to bundle the font into the widget itself. The alternative, loading it from a public CDN, means allowlisting the CDN's origin, and that same entry puts the origin into `script-src` and `style-src`, where only origins trusted to serve executable code belong. The allowlist in question is the `resourceDomains` array in the UI resource's `_meta.ui.csp` object.